A dataset that was uploaded as input for Claude's code execution tool may no longer be useful once the charts are finished. To stop it from being retained, its owner either issues an explicit delete or waits for the file's configured expiration. Until one of those happens, the file stays stored. Both options belong to the Files API, Claude Platform's file store at `/v1/files`, which has the status "Not eligible" for zero data retention.